A custom Skill for status reports embeds all the steps involved in generating the report, which suits reports that recur. After the Skill has been created, it can be used anywhere in Claude by referencing its name or its description. That reference triggers Claude to run the status-reporting workflow automatically, in the way the Skill lays it out.